An operations engineer has a Claude Agent SDK app that forwards agent status messages to Slack. She wants fewer of them, so she filters her `Notification` hook with `"Bash"`, the filter that already works on her tool hook. That filter is aimed at the wrong value.

A hook is a callback that runs on an agent event, and a matcher filters when it fires. The `matcher` field is a string that defaults to `undefined`, and the SDK tests it against a different value depending on the event type. Tool-based hooks such as `PreToolUse` match against the tool name, so `"Bash"` suits them. `Notification` hooks match against the notification type, so her pattern has to name a notification type instead. SDK matchers follow the same rules as matchers in Claude Code settings files, including the exact-string and regular-expression evaluation paths and the matcher values for each event type.